A two-person startup is preparing its Claude Code plugin for a listing in Anthropic's directory. The founders already have a logo, a help page and the standard pages on their website, and they need to know how the listing picks them up.

The listing draws on five string fields in the plugin manifest, `.claude-plugin/plugin.json`. `icon` supplies the listing's icon. `documentationUrl` gives the documentation link, `supportUrl` the support link, `privacyPolicyUrl` the privacy policy link and `termsOfServiceUrl` the terms of service link. All five are top-level keys, and none is required, since `name` is the only required key. This manifest sets the four links:

```json
{
  "name": "invoice-helper",
  "documentationUrl": "https://example.com/docs",
  "supportUrl": "https://example.com/support",
  "privacyPolicyUrl": "https://example.com/privacy",
  "termsOfServiceUrl": "https://example.com/terms"
}
```